`usage` on a `results.jsonl` row is one of four perf keys that the `/claude-api build-eval` full viewer reads by exact name; the others are `latency_s`, `tool_calls` and `web_searches`. Together they make up the default perf columns for a Claude app's eval.

```
usage: {input_tokens, output_tokens, cache_read_input_tokens, cache_creation_input_tokens}
```

Keys that the runner did not track appear as zeros. Declaring a `perf_fields` list in `_state.json` makes the table show the per-case fields that were really measured.